A developer is testing a sign-in flow between Claude Code and a server her team is building. Over one afternoon she collects four different failures that mention issuers, endpoints and URLs, and she assumes they belong with connection problems.

The Claude Code error reference classifies all four as authentication errors:

- `Issuer mismatch in authorization response (RFC 9207)`
- `Stopped an OAuth request`
- `Refusing to send credentials to non-https token endpoint`
- `This server's URL is missing or not a valid URL, so sign-in can't start`

OAuth is the sign-in protocol these exchanges use. Two of the messages state their cause directly: one is a refusal to send credentials to a token endpoint that doesn't use https, and another says that sign-in can't begin without a valid server URL. To find the explanation and recovery steps for any of them, she looks under Authentication.